Three to five is the recommended number both for a brand's voice attributes and for its core messaging pillars, the themes it communicates consistently. To prevent misinterpretation, every attribute is defined by what it does not mean as well as by its practical meaning and an example. Pillars are ranked in a hierarchy and each is tied to audience needs. This 3-5 guidance comes from the Brand Voice Documentation Framework in `brand-review`, a skill in Anthropic's Marketing plugin.